**Adding, viewing and deleting videos in a Zoom VOD channel**

Videos go into a Video On-Demand (VOD) channel in the Zoom Events API through a POST request, and a GET request to that same collection shows which videos the channel holds. Taking one video out uses DELETE on a longer path ending in the video's ID.

```
/zoom_events/hubs/{hubId}/vod_channels/{channelId}/videos
/zoom_events/hubs/{hubId}/vod_channels/{channelId}/videos/{videoId}
```

The Events reference of the Zoom plugin, in Anthropic's knowledge-work-plugins repository, names the add call `AddVODChannelVideos`, the list call `ListVODChannelVideos` and the single-video deletion `DeleteVODChannelVideo`.